Claude Sonnet 5.6 has thinking always on. On the Claude API it rejects `thinking: {"type": "between_tools"}` with a 400 error that starts `"thinking.type.between_tools" is not supported for this model.` and continues by advising `"thinking.type.adaptive"` and setting `output_config.effort` to `"low"`. Thinking can add cost and latency, so when moving to Claude Sonnet 5.6, begin at `low` effort:

```json
{"output_config": {"effort": "low"}}
```